**An Admin API key does not work for listing a workspace's service accounts**

Listing the service accounts in a workspace through the Claude API cannot be done with an Admin API key. The credential has to be an OAuth access token scoped to `org:admin`, which comes either from running `ant auth login --scope org:admin` or from a workload identity federation rule. That requirement belongs to `GET /v1/organizations/workspaces/{workspace_id}/service_accounts`, the List Service Account Workspace Members endpoint.